**Q: I'm an Owner and want to roll out the new Claude projects. What do I toggle, and what should I tell my team to click afterward?**

Turn on the setting named Project coordinator. That enables the new version of Claude projects, which is in public beta on Team and Enterprise plans, for your organization. Your users then open Projects in the sidebar and select "New project." They can do this on the web, in Claude Desktop, or in Claude Mobile.

Confirm the prerequisites beforehand: Chat and Cowork unified (in Organization settings > Capabilities) and Claude Code cloud sessions must both be on. Owners and Primary Owners can enable Projects on either plan, and on Enterprise so can custom roles with Owner access.